**Q: Oops, I pasted our API key into the chat while setting up a connector in Claude for Manufacturing. What is Claude supposed to do with it?**

The custom-connector skill tells Claude to say plainly that the key should be rotated because it has touched the transcript, and that nothing was done with it. Claude is to call it only "the key you pasted" and never repeat any part of it, whether quoted, in code formatting, or inside the rotation instruction. Before sending, it is told to check the reply for any run of eight or more of the key's characters. Credentials belong in connector settings on the customer's side, entered through their own secure path, and never in the conversation.